Lena, a QA engineer at an education startup, is reading logs from a teammate's Python agent that runs on Claude. The text is full of angle-bracket tags, and she cannot tell which parts are requests, which are results and which part is meant for the student.

The tags come from the `hwchase17/xml-agent-convo` prompt on LangChain hub, which the Claude Cookbook tutorial "Claude RAG agents with LangChain v1" (March 14, 2024, `langchain` 0.1.11) uses with `claude-opus-5-5`. The prompt instructs the model to call a tool with `<tool></tool>` and `<tool_input></tool_input>`, tells it that results come back in `<observation></observation>`, and asks for the final reply between `<final_answer></final_answer>`. Its built-in example reads:

```
<tool>search</tool><tool_input>weather in SF</tool_input>
<observation>64 degrees</observation>

<final_answer>The weather in SF is 64 degrees</final_answer>
```

Lena should treat the last tag's content as the reply and the other tags as the tool exchange behind it.